The icd10-cm-skill is a skill in the healthcare plugin of the anthropics/healthcare GitHub repository. It turns a clinical note into billable ICD-10-CM diagnosis codes. Its third step directs Claude to look up every diagnosis with the tools of the ICD-10 Codes connector, "including diagnoses you're sure you know." The skill gives its reason plainly: code sets change every October, so a remembered code for a common condition may be out of date. Because the connector holds the current set, Claude is told to trust it over recall.